**If Claude Sonnet 5.6 has fallback credit on Foundry hosted on Azure, surely Claude Opus 5.6 does too? Same version number.**

The matching number doesn't carry over. On Microsoft Foundry (hosted on Azure), the Opus models listed for fallback credit are Claude Opus 5.5 and Claude Opus 5. Claude Opus 5.6 is absent. The Sonnet entries are Claude Sonnet 5.6 and Claude Sonnet 5.5, which makes Sonnet the only family with a 5.6 model on that list.

Fallback credit is a Messages API beta, enabled by a header such as `fallback-credit-2026-07-01`, that reduces the cost of retrying a refused request on a second model. If you want it with Claude Opus 5.6 on Foundry, that model is listed for Microsoft Foundry (hosted on Anthropic).